**I keep seeing Kapture mentioned and I assumed it only works as a screenshot grabber for Claude. Is that all it is, or am I missing something?**

Screenshots are only one part of it. According to its Claude marketplace listing, Kapture Browser Automation enables AI assistants like Claude to control web browsers through a Chrome DevTools extension. It acts as a bridge between MCP clients, meaning applications that speak the Model Context Protocol, and browser automation. Through that bridge you can navigate pages, interact with elements on them, capture screenshots and extract information from websites. The listing's wording, "AI assistants like Claude," also presents Claude as one example of an assistant that can use Kapture rather than the only one.